For authoritative Model Context Protocol (MCP) requirements, implementers should consult the current specification and its changelog, even when the question concerns how features are deprecated. The design of the deprecation policy as originally accepted is recorded in a Process-type SEP that Den Delimarsky (@localden) authored and sponsored, created on 2026-04-17. That document is SEP-2596, "Specification Feature Lifecycle and Deprecation Policy". Because its status is Final, it serves as a historical record and does not reflect later changes to the protocol.